Comparing open bugs with project notes may take tools from a tracker and from a wiki, each hosted on its own Model Context Protocol (MCP) server. One Messages API call can serve both through Claude's beta MCP connector. Every server adds two things to the request: a definition in `mcp_servers`, and a corresponding `mcp_toolset` object in `tools`. In the Anthropic Python SDK:

```python
import anthropic

client = anthropic.Anthropic()

response = client.beta.messages.create(
    model="claude-opus-5-6",
    max_tokens=1000,
    betas=["mcp-client-2026-11-21"],
    messages=[{"role": "user", "content": "Compare open bugs with the project notes."}],
    mcp_servers=[
        {"type": "url", "url": "https://mcp.example1.com/sse", "name": "tracker", "authorization_token": "TOKEN1"},
        {"type": "url", "url": "https://mcp.example2.com/sse", "name": "wiki", "authorization_token": "TOKEN2"},
    ],
    tools=[
        {"type": "mcp_toolset", "mcp_server_name": "tracker"},
        {"type": "mcp_toolset", "mcp_server_name": "wiki"},
    ],
)
```